After watching Claude Cowork fill out web forms for her volunteer group, a retiree has an idea: Claude could log in to her bank to pay the monthly bills and update details on her clinic's patient site.

Those errands are ones to do herself. Anthropic strongly advises against using the built-in browser in Claude Cowork to manage or take actions involving sensitive information, such as financial accounts, medical information or other people's personal data. The built-in browser is the one Claude operates in the side panel of the Claude Desktop app. Switching to Claude in Chrome, the extension that works in her own Chrome browser, doesn't change the advice, because it covers both.

Both browsers run safeguards, but these can't remove the risk of prompt injection, where instructions hidden in a webpage try to redirect Claude.